Offline environments got a way to hold on to their plugin marketplace data in Claude Code 2.1.90, released April 1, 2026. If `git pull` fails, the marketplace cache that already exists can be retained. An environment variable controls this behavior, and its name is `CLAUDE_CODE_PLUGIN_KEEP_MARKETPLACE_ON_FAILURE`.